**The bridge to Enterprise Frontier Safeguards**

To ease the move to Enterprise Frontier Safeguards (EFS), its offering for organizations that find Anthropic-held retention difficult, Anthropic gives eligible customers a temporary alternative to the default 30-day minimum retention on Claude Fable 5, Fable 5.1, and Fable 5.2. That alternative is the option to use zero data retention, or ZDR. Three conditions define it: the customer must be eligible, the use must be the customer's own internal business applications, and the option lasts for a limited time as a transition to EFS. It can be changed or withdrawn by Anthropic, including in response to misuse.